**Would a fresh try finish sooner?**

Take the slowest tasks in a Claude API workload and ask that question of each. For a short lookup whose call stalled, or a run that sampled an unusually slow path, a new try could well finish first. For a task that must produce a lengthy report, a new try is lengthy too and starts later. The first group is where hedged requests, second attempts launched at a deadline and raced against the original, are expected to pay off. They require an operation that is safe to repeat.